An organization that wants to decide which teams can use Claude Cowork, Anthropic's product for handing Claude multi-step work, can manage that through role-based access controls. If the aim is instead to disable Cowork for the whole organization, admins have a toggle in Admin Settings that turns it off whenever they choose.